**Q: Does the Claude Messages API have types for overriding configuration on one browser action at a time, and what are they called?**

Yes. The browser toolset has config override objects defined per tool, with the tool's name reflected in the type name. They include:

- `BrowserMiddleClickConfig` for `middle_click`
- `BrowserMouseMoveConfig` for `mouse_move`
- `BrowserNavigateConfig` for `navigate`
- `BrowserNewTabConfig` for `new_tab`
- `BrowserReadConsoleConfig` for `read_console`
- `BrowserReadNetworkConfig` for `read_network`

These objects are separate from two other types that each tool has. The input type, such as `BrowserNavigateInput`, describes what a call to the tool takes. The tool use block, such as `BrowserNavigateToolUseBlock`, represents the call itself. `BrowserNavigateConfig` holds the config overrides for `navigate`.